Because biological systems are dynamic, the Intuition Pumps skill in Anthropic's bio-research plugin wants a project to ask how it can record a process and not only a snapshot; this principle is Dynamic Over Static. A companion principle holds that a single observation often shows less than a high-throughput or systematic approach would, and the skill labels it Systematic Over One-Off.